**Q: We keep our Azure services off open networks as a habit. Can the Claude endpoint in Microsoft Foundry join our VNet setup?**

Yes. To restrict network access to Claude in Microsoft Foundry, add the Foundry resource to a private network, meaning an Azure Virtual Network. The resource is the top-level object in Foundry: it carries your security and billing configuration and contains the Claude deployments that API requests call. It is the resource that you place in the private network.

Microsoft's instructions for this are at `https://learn.microsoft.com/en-us/azure/foundry/how-to/configure-private-link`.